A campsite-booking assistant has a custom tool that returns availability for one site on one date. Its developer wants Claude to write a loop in the sandbox that calls this tool across a whole weekend, and needs to know which models allow code to reach out to tools that way.

On the Claude API this ability is programmatic tool calling: code running inside the code execution tool calls the other tools in the same request. The Models API reports it per model in the top-level `capabilities.code_execution` value, so that is the field to read here.

The name invites a misreading. It does not say whether a model accepts the code execution tool itself; `capabilities.server_tools.code_execution.supported` says that. The booking request also needs `code_execution_20260120` or later, and programmatic tool calling isn't available on Claude Haiku 4.5.